# Briefing: cross-border marks in `/ip-legal:clearance`

**Subject.** The `/ip-legal:clearance` skill in Anthropic's claude-for-legal repository runs a first-pass trademark triage. This briefing covers what it tells Claude to do when a proposed mark will be used, registered or enforced outside English-speaking markets or outside the US.

**The risk.** With non-English-speaking jurisdictions in scope, the skill says, an English-only phonetic sweep misses the most common source of cross-border conflicts.

**Three added checks.**

- *Translation equivalents:* the mark rendered in the relevant languages. According to the skill, the EU's foreign-equivalents doctrine treats a translation as the same mark for confusion purposes.
- *Transliteration:* the mark written in the relevant script, with Cyrillic, Chinese/Japanese/Korean, Arabic, Hangul and Thai named. The skill describes phonetic equivalence across scripts as a recognized conflict basis.
- *Script variations:* marks registered in a non-Latin script that sound like the proposed mark when romanized.

**If the analysis cannot be done.** Claude is told to disclose it: "Cross-language phonetic and translation-equivalent analysis not performed — this is the most common source of cross-border conflicts. A clearance search in [jurisdiction] should include it."

**The EU standard.** Under Art. 8(1)(b) EUTMR, as the skill describes it, confusion is judged by global appreciation, a holistic look at all relevant factors from the average consumer's viewpoint. Compared with US tests, sound counts for more, translations are considered as standard, the earlier mark's distinctiveness has more weight, and "likelihood of association" extends beyond source confusion.

**Jurisdictions with no listed framework.** Outside the US, EU and UK, Claude must not quietly substitute US doctrine, which would yield "a wrong answer that looks right." It offers to search for the applicable standard, suggests routing to that jurisdiction's trademark specialist, or notes the jurisdiction as out of scope.